Withdrawing an invite and changing a group's membership followed different header rules when the Admin API began managing people in Claude Enterprise (claude.ai) organizations, in beta for all of them, on July 14, 2026. The invite request needed no beta header, and neither did sending invites or listing, looking up by email address, changing the role of, or removing members. The group request did need one, as did any other group management request or a read of custom roles: `anthropic-beta: ce-user-management-2026-07-13`.